Host-executed custom tools replace the vault `environment_variable` credential in four situations in Claude Managed Agents. With such a tool, your own process makes the authenticated call instead of the agent's container. The four cases are:

1. The session runs in a self-hosted sandbox, where environment-variable credentials are not yet supported.
2. The client rejects the vault's opaque placeholder through local format validation.
3. The secret must never leave your infrastructure.
4. The call needs host-side binaries.